Two surprises can come up while Claude Approvals runs in observe mode, where its GitHub check usually ends neutral. First, a pull request aimed at a non-default branch shows no **Claude Approvals** check at all, except when it modifies a policy or classifier file. Second, Approvals can keep back a result that would pass, for example because a second open pull request shares the same latest commit. Read the summary to learn what releases it. That held-back state is the one whose title says Withheld.